Processes run by Anthropic can be attributed in more than one way in the Claude Compliance API Activity Feed. Work done on behalf of a particular user may be logged under that user as `user_actor`, which is why that label alone does not prove the person acted. Background automation that operates without any customer or user credential has its own `actor.type`. It includes a nullable `service` field giving the process name where known, and it is called `system_actor`.